# Briefing: size limits in html-plan blocks

The html-plan plugin in Anthropic's claude-plugins-community repository aims at a plan you can read in a minute and answer in place. Its skill sets a size for several blocks.

**Call trees: under about 15 rows.** A `doc-calls` block shows what changes as a tree of calls. More detail can be attached to the tree: `<template for="symbol">…</template>` hangs any other block off a row, and the `files` attribute adds a pane listing the files touched. Each marked row offers two buttons, strike and comment, which appear on hover or after a tap. A struck row takes its whole subtree along, and the reader's response lists it.

**Schemas: 5 to 10 members.** A `doc-schema` block shows a data shape in its own language. The skill asks for only the members that matter, followed by a comment such as `// … 14 more`. Notes are written as comments in that language and run one clause.

**Code slices: 10 to 25 lines.** A `doc-code` block can direct attention with `hl="4-5,9"`, soft-wrap long lines with `wrap`, add a line beneath its header with `caption`, or start closed with `collapsed`. Pins mark individual lines: `<doc-pin line="N">` takes the gutter number, `old="N"` addresses a removed line, and `tone` is `info`, `warn`, `risk` or `ok`. A pin's text says what the line is, in a clause.

```html
<doc-code src="server/src/mail/send.ts" lines="20-34" hl="27">
  <doc-pin line="27" tone="warn" title="Throws on a refused address">The worker must catch this.</doc-pin>
</doc-code>
```

**Questions: 15 words at most.** In a `doc-ask` block, the form that holds a decision, the first `<p>` is the question. "Should a failed send retry on its own?" fits easily. Control names in these forms must also be unique across the page.